`Anthropic` 13.0.0, a major release of the Anthropic C# SDK on NuGet, introduced Claude API version `2026-10-21` to that SDK. No earlier release of the package used it. The pairing follows the SDK's general rule, under which requests use the API version that was current when the installed major version was released. A C# application whose package reference points to a version below 13.0.0 does not send its Claude API requests under `2026-10-21`.